**Import as my own: the final recovery step**

**Import as my own** completes the recovery of chat or task files that an earlier export left out in Claude Desktop on third-party (3P). After deleting the sessions that are missing files, the user imports the new export file and clicks it. With Claude Desktop 18.19841.0 or later on both devices, the import brings the designs and slide decks in that file, as they were on the old device at export time. These steps don't delete the user's other sessions, projects, or scheduled tasks.